By default, each tool listed in a Claude Messages API request's `tools` array is offered to the model from the first turn. To hold one back for later under the beta mid-conversation tool changes feature, declare it with `defer_loading: true`. A tool can also become unavailable because a `tool_removal` block withdrew it. In both cases, the block that makes the tool available is `tool_addition`, placed in a `role: "system"` message:

```json
{"type": "tool_addition", "tool": {"type": "tool_reference", "name": "get_weather"}}
```